Someone who selected "Ask each time" for sharing voice recordings on their iPhone will not see that question when talking to Claude from their wrist. Since no prompt appears, no audio is shared with Anthropic, and whatever recording exists is usually deleted within two days. The underlying rule is that the iPhone's sharing setting also governs voice conversations in Claude for Apple Watch.